**Q: I believe I can switch our Claude Code managed settings mode and reorder the RBAC Groups in a single call, so the two changes land together. Correct?**

Correct. In the beta Claude Code Managed Settings API, the configuration endpoint changes the organization's managed settings mode, the RBAC Group order, or both, in one atomic write:

```
POST /v1/organizations/claude_code/managed_settings/configuration
```

You can also use that same `POST` to change only the mode or only the order. To see the current values before you write, send a `GET` to the same path, which retrieves the organization's Claude Code managed settings mode and its RBAC Group order:

```
GET /v1/organizations/claude_code/managed_settings/configuration
```